A data engineer at a call centre is building an admin screen for bulk transcription. Operators must be able to start a run, see all runs, check one, stop a mistaken one and view results file by file.

Batch mode in Zoom AI Services Scribe, its asynchronous mode for stored archives and large sets, has an endpoint for each action. The `scribe` skill in the Zoom plugin for Claude lists them:

| Method | Path | Use |
|---|---|---|
| `POST` | `/aiservices/scribe/jobs` | Submit asynchronous batch job |
| `GET` | `/aiservices/scribe/jobs` | List jobs |
| `GET` | `/aiservices/scribe/jobs/{jobId}` | Inspect job summary/state |
| `DELETE` | `/aiservices/scribe/jobs/{jobId}` | Cancel queued/processing job |
| `GET` | `/aiservices/scribe/jobs/{jobId}/files` | Inspect per-file results |

The stop button maps to `DELETE`, which is listed for jobs that are queued or processing. The file-by-file view uses the path ending in `/files`.